The containers are up at a car-wash chain, yet Claude's calls to the loyalty-points MCP server all end in a 503. The developer retyped the compose file from memory and wrote the command as `tunnel --no-autoupdate run`.

In a manual Docker Compose install of MCP tunnels on Claude Platform (research preview), that omission is a documented cause. No ingress rules are pushed in the manual flow, so the `cloudflared` container learns its forwarding target only from the `--url` flag. Lacking it, cloudflared has no route for incoming requests and answers each with a 503. The service needs the complete command:

```yaml
cloudflared:
  command: tunnel --no-autoupdate run --url http://localhost:8080
  network_mode: "service:mcp-proxy"
```

Port 8080 is where the `mcp-proxy` container listens, and the `network_mode` line lets `localhost` reach it from inside cloudflared.